**Troubleshooting: `IllegalArgumentException` from `addTool()` in the Anthropic Java SDK**

*Symptom.* Building a request fails at a line such as `.addTool(GetWeather.class)`, where `GetWeather` is a class whose fields define a tool's parameters.

*Cause.* The `addTool()` method that accepts a class belongs to the builder of the beta `MessageCreateParams`. Unless told otherwise, it inspects the JSON schema that the SDK derived from your class, in your own process, and throws `IllegalArgumentException` when the schema contains something the check disallows. A `Map` field triggers it, and so does `minimum`.

*Is the API's rule the same?* Not exactly. The Claude API supports a subset of JSON Schema, and the SDK's local check approximates that subset without matching it in every detail. `pattern` and `default` are examples of keywords the local check refuses.

*Fix.* You can remove the offending construct from the class, or hand the decision to the API for that tool by adding a second argument, `JsonSchemaLocalValidation.NO`:

```java
import com.anthropic.core.JsonSchemaLocalValidation;
import com.anthropic.models.beta.messages.MessageCreateParams;
import com.anthropic.models.messages.Model;

MessageCreateParams.Builder createParamsBuilder = MessageCreateParams.builder()
    .model(Model.CLAUDE_OPUS_5_6)
    .maxTokens(2048)
    .addTool(GetWeather.class, JsonSchemaLocalValidation.NO)
    .addUserMessage("What's the temperature in New York?");
```

The flag lives in `com.anthropic.core` and applies only to the tool it is passed with. Other classes added with the one-argument form are still checked locally. Skipping the local check does not remove validation altogether, since the API remains the judge of the schema. Because these are beta parameters, the finished request goes to `client.beta().messages().create(createParamsBuilder.build())`, which returns a `BetaMessage`.